Sorting the backlog for a dog-walking app's scheduling agent, the founder wants to label each security ticket as "recommended" or "judgment call" and doesn't know which is which.

Anthropic's guide to securing Claude Managed Agents (beta) marks two measures as optional. One is the organization's IP allowlist, which limits the addresses that requests can come from. An organization admin sets it up. It is worth considering if you use the first-party Claude API and your requests come from fixed public IP addresses that you control, and addresses you miss can be locked out.

The other is an offline review job. You run it yourself, on a schedule, and it reads the events of each session that went idle or terminated.

Those two tickets are the judgment calls. Network limits, vault credentials, web allowlists, tool permissions and budgets all rank ahead of them in importance.